`modelPricing` became supported inside the `managedSettings` option in version 0.3.246 of the Claude Agent SDK for TypeScript. The support is for hosts that set `CLAUDE_CODE_PROVIDER_MANAGED_BY_HOST`. There is one exception to the host's control: an admin-managed settings source that sets `modelPricing` still wins over the value the host passes.

```ts
{ managedSettings: { modelPricing } }
```